`disableAgentView` is a Claude Code managed setting that turns off `claude agents`, the `--bg` flag, the `/background` command, and the on-demand supervisor. Organizations that would rather keep agent view have another option, `processWrapper`. That key prefixes the background-agent supervisor, its workers, and the other covered background processes with a required corporate launcher instead of turning the feature off.